# Ask an engineer: is one small tool worth adding for Claude Fable 5.1 vision?

*"My app sends scanned engineering schematics to Claude Fable 5.1. The labels are tiny, and I have no capacity to operate a container for the model. Can I do anything useful short of that?"*

Yes: give the model an image-cropping tool. Claude Fable 5.1 performs best on complex visual inputs, such as dense charts, when it can go back and forth, analyzing the picture, cropping to a region, and verifying by eye what it found. A crop tool supplies the middle step of that cycle.

Make sure that the tool does two things to the region the model picks: it cuts that region out, and it enlarges it before returning it. With a magnified piece of your schematic in view, the model can examine a specific label in more depth. The tool also scales test-time compute, the computation spent while answering a request, with image tokens.

You don't need to design the tool from nothing. A working definition is in the crop tool recipe at https://platform.claude.com/cookbook/multimodal-crop-tool.

Keep your expectations in proportion. A crop tool by itself helps, and it is the option to choose when a container is too much overhead, as it is for you. The full benefit, however, belongs to the larger setup, in which Claude Fable 5.1 runs as an agent with a container holding the raw images and basic image-processing libraries.